# Troubleshooting an MCP connector before directory review

These entries cover problems an author may find while calling each tool of an MCP server meant for Anthropic's connector directory, the listing of connectors for Claude users.

## A valid call returns "Internal Server Error"

Each tool has to respond successfully when its parameters are valid, so the underlying failure needs fixing first. The message is a second problem, because generic errors such as "Internal Server Error" or "Bad Request" that carry no detail fail review.

## An invalid value is accepted without complaint

Suppose an order lookup tool receives a malformed date and carries on as if nothing were wrong. The server should validate its inputs and reply with an actionable error, for example one that names the bad field and the format it expects.

## A summary request returns every record

Responses must be reasonably sized for the task. When the request is for a summary, returning a full database dump breaks this rule. Send back the summary that was asked for.

## The tool does something its description omits

If the description reads "Lists open orders" and the tool returns closed orders as well, the two disagree, and a description must match actual behavior. Change the code or the wording. A good description states precisely what the tool does and when to invoke it, and it describes the tool instead of telling Claude how to act.

## A tool name has grown very long

Count the characters. The directory allows tool names of up to 64 characters, so a name of 65 or more has to be shortened. Detail about scope can move into the description, leaving a name such as `list_open_orders`.